Did Anthropic accept the secret that a wind farm operator's engineer pasted in a minute ago? The containers linking the turbine-status server to claude.ai have started, but a started container doesn't answer that.

The log of the `tunnel-client` service does. For a Claude Enterprise MCP tunnel on Docker Compose, run:

```bash
docker compose logs tunnel-client | grep -E "relay authenticated|at capacity"
```

Good output contains `relay authenticated` lines that list your route names, the names given to each MCP server in the config files. Those lines mean that Anthropic accepted the connect token. No `at capacity` line should appear, and different output calls for the procedure for checking an MCP tunnel.

The check has a limit. It doesn't prove that the domain and the certificate are correct, which only a tool call through the tunnel proves.